# Two sides of an argument: Claude Sonnet 5.5 or Claude Opus 5.5 for automated bug fixing

Both positions draw on Anthropic's 478-problem subset of SWE-bench Pro, a coding benchmark. Effort is the setting that trades cost for intelligence, and its default is `high` on Claude Sonnet 5.5 and `medium` on Claude Opus 5.5.

**The case for Claude Sonnet 5.5.** Default against default, Claude Opus 5.5 cost about twice as much and did slightly more work per task. For a team already on Claude Sonnet 5, the move changes just one price: cache reads, the charge for prompt content served from the prompt cache, cost half as much on Claude Sonnet 5.5. Every other price is identical.

**The case for Claude Opus 5.5.** The doubled cost bought about 5 percentage points more solved tasks. The default is also only one operating point. At `low`, Claude Opus 5.5 used fewer tokens than Claude Sonnet 5.5 at `high`: a little over half the output tokens and a little over a third of the cache reads.

**Common ground.** Either choice depends on prompt caching. Re-priced without it, the same runs would have cost 2.4 to 5.4 times the metered amount. Claude Opus 5.5's multiples were 2.4 at `low`, 3.3 at `medium`, 3.8 at `high` and 5.4 at `xhigh`, the last from one run. Claude Sonnet 5.5's were 2.4 at `medium` and 3.1 at `high` when cache reads are priced at $0.10 USD per million tokens. At its launch price of $0.20 USD per million tokens, the `high` multiple is 2.8.

**What would settle it.** The team needs cost per completed task on its own repositories, with Claude Opus 5.5 at `low` and `medium` and Claude Sonnet 5.5 at `medium` and `high`.